An advertiser who wants accounts watched on a recurring basis can set up agents that do so on a schedule. This capability appears in the Claude marketplace listing for a paid media agent that works inside Claude, next to tasks such as building reports and diagnosing performance. The plugin that offers these scheduled agents is GoMarble.